Starting a request from outside the Claude app on an iPhone does not exempt it from the usage limit. A question sent through Siri or Spotlight search counts toward overall usage, and so does a conversation begun from a button on the Home Screen or Today View. The first route is the "Ask Claude" intent and the second is the Claude widget. Both belong to Claude for iOS and require iOS 18 or later.